Recommendations on whether a clinical trial should continue, be modified or be terminated come from an independent expert group that periodically examines the accumulated data. Its review covers participant safety and the study's conduct and progress, with efficacy added when appropriate. The advice goes to the study investigators and to the funding NIH Institutes or Centers (ICs). FDA-Clinical-Protocol-Template.md, part of Anthropic's anthropics/healthcare repository, names this group the Data and Safety Monitoring Board (DSMB).